**Reference card: when to hold an upload back**

Uploading again is often the wrong first move in the Claude Platform Plugins API. Each entry names what has to happen before more files are sent.

**The upload failed with `400`, `401`, `403` or `413`.** Fix the cause first.

**It failed with `429`.** Wait for the time in `retry-after`, then resend. If the call went through the `ant` CLI, which retries by default and cannot be told not to, or an SDK client with retries on, an earlier attempt may have stored the files. Check for that first, and do the same after a final `409` with no `error_code`.

**It failed with `409 plugin_name_taken`.** See whether your own earlier attempt created the plugin.

**It failed with `404`.** Review the IDs that you sent and the other causes of a `404`. If none fits, treat the response as a `5xx`.

**It failed with a `5xx` other than `registration_pending`, or no response arrived.** Find out whether the upload was stored.

**The version's content scan is `errored` with `scan_unavailable`, and so is every other scanned version in the list.** Results may still be unavailable, so keep rechecking until a limit that you set, for example 1 hour. At the limit, get a new scan only if no version of the plugin has ever scanned as `pass` or `warn`. If one has, come back later. The value has hyphens under the `ce-plugins-2026-09-01` beta.

The exception is `503` with `error_code: "registration_pending"`, where uploading the same files again is the repair.